**Who else besides my client can write a `user.custom_tool_result` event in Claude Managed Agents? I log each one as "sent by us" and want to know whether that label is safe.**

It isn't safe in a session with async tools, the Claude Managed Agents (beta) setting under which the agent makes tool calls from short scripts that it writes. Three writers are possible there: your client, the server and a script.

The server writes this event when it closes a call, which can happen while your code is still running the tool, such as at an interrupt. In that case the server ignores your result, although your code keeps running. A script can also send the event. Drop the "sent by us" label as a default, since seeing the event on the stream doesn't mean that you sent it.